The product manager at a small property-management firm asks why the tenant-messaging assistant gives uneven answers, and why fixing the instructions takes her engineer so long. Anthropic addressed this difficulty when it announced prompt evaluation in the Anthropic Console on July 9, 2024. According to Anthropic, the quality of a prompt significantly affects the results an AI-powered application produces. It also said that writing a high-quality prompt is hard because it calls for two things at once: deep knowledge of what the application needs and expertise with large language models. Anthropic said it had streamlined the process of producing good prompts in order to speed up development and improve outcomes, offering generation, testing and evaluation inside the Console.